After turning on the sandbox in Claude Code, a platform engineer finds that a Bash command which used to post deployment notes back into his session can no longer connect.

The command was writing to the session's inbox socket, the endpoint where cross-session messaging delivers messages. On macOS and Linux, including WSL 2 (Claude Code v2.1.224 or later), it is a Unix domain socket. In a sandboxed session, being able to reach it is a prerequisite for posting, and the sandbox's Unix-socket settings decide that.

Two settings control whether a Bash command can reach the socket from inside the sandbox: `sandbox.network.allowAllUnixSockets` and `sandbox.network.allowUnixSockets`. He reviews those to restore access, and the same settings serve anyone who wants to keep sandboxed commands away from the socket. Messages that get through still pass the session's inbound controls, such as `crossSessionInbound`.